**Allowing 200,000 characters from a schema tool**

A Model Context Protocol (MCP) tool that returns a whole database schema can run past the 50,000 characters at which Claude Code normally saves a result to disk. To give such a tool room for 200,000 characters, the server describes it in its `tools/list` response with a `name`, a `description` and one extra `_meta` key:

```json
{"name": "get_schema", "description": "Returns the full database schema", "_meta": {"anthropic/maxResultSizeChars": 200000}}
```

The number `200000` sits below the 500,000-character ceiling that Claude Code enforces. The key that carries it is the `anthropic/maxResultSizeChars` annotation.